After a hackathon, a fintech company's cleanup script must return participants to their normal Claude budgets. The developer's first idea is to look up each person's old default and write that number back by hand.

Deleting the exception is simpler. In the Spend Limits API, `DELETE /v1/organizations/spend_limits/{spend_limit_id}` removes a per-user override, a spend limit set for one member. That member then falls back to any inherited seat-tier, group, or organization default. With the Python SDK:

```python
client = anthropic.Anthropic()

deleted_spend_limit = client.beta.organization.spend_limits.delete(
    "spl_01RsTuVwXyZaBcDeFgHiJk"
)
print(f"id: {deleted_spend_limit.id}")
```

The script should pass the IDs of per-user overrides, because seat-tier, group, and organization-level rows cannot be deleted through this endpoint. The API serves Claude Enterprise organizations only, and deletion requires an Enterprise Admin API key with the `write:spend_limits` scope.